**Q: How does a calculated value point back to the measurement it came from in output from the instrument-data-to-allotrope skill?**

Through a `data-source-aggregate-document`, which the skill (in the bio-research plugin of Anthropic's anthropics/knowledge-work-plugins repository) says calculated values MUST include for traceability in Allotrope Simple Model (ASM) output. Its `data-source-document` entries give a `data-source-identifier` and a `data-source-feature`. In the skill's example, the `calculated-data-document` entry also has `calculated-data-identifier`, `calculated-data-name` and a `calculated-result` with a value and unit:

```json
"calculated-data-aggregate-document": {
  "calculated-data-document": [{
    "calculated-data-identifier": "SAMPLE_B1_DIN_001",
    "calculated-data-name": "DNA integrity number",
    "calculated-result": {"value": 9.5, "unit": "(unitless)"},
    "data-source-aggregate-document": {
      "data-source-document": [{
        "data-source-identifier": "SAMPLE_B1_MEASUREMENT",
        "data-source-feature": "electrophoresis trace"
      }]
    }
  }]
}
```

Here the DNA integrity number of 9.5 traces to the electrophoresis trace of `SAMPLE_B1_MEASUREMENT`.